**Triggering token rotation and choosing outputs during MCP Tunnels setup**

Rotating the tunnel token through the setup binary in MCP Tunnels (private beta) happens when a change-detection string gets a new value, and that string is `--token-version`. Results land in the Kubernetes Secret `mcp-gateway` unless `--output` names another destination as `dir:/path` or `k8s-secret:NAME`. The server certificate lasts 90 days (`2160h`) unless `--cert-duration` says otherwise. Two inputs are mandatory: the API base URL (`API_URL` or `--api-url`) and a tunnel-scoped token (`API_TOKEN` or `--api-token`). All five flags belong to `setup init`.